`client.messages.batches.create` takes an object with a `requests` array and starts a batch in Claude's Message Batches API, which processes Messages API requests asynchronously. In the TypeScript SDK (`@anthropic-ai/sdk`), every array entry has a `custom_id` and a `params` object containing `model`, `max_tokens` and `messages`. The batch object that comes back includes an `id` and a `processing_status`.

```typescript
import Anthropic from "@anthropic-ai/sdk";

const client = new Anthropic();

const messageBatch = await client.messages.batches.create({
  requests: [
    {
      custom_id: "request-1",
      params: {
        model: "claude-opus-5-6",
        max_tokens: 16000,
        messages: [{ role: "user", content: "Describe the water cycle" }],
      },
    },
  ],
});

console.log(messageBatch.id, messageBatch.processing_status);
```